The scheduling tool at a veterinary clinic drafts appointment reminders with Claude, and its developer wants it off the 0.x line of the `anthropic` Python SDK. Some of its automated test jobs still run on Python 3.9.

Moving to 1.x touches three things beyond the call sites. First, the `anthropic` requirement moves to 1.x, written in whatever pin style the project already uses. Confirm that a 1.x release is published before writing the pin, and take the newest one:

```bash
pip index versions anthropic
```

Second, the lockfile (such as `uv.lock` or `poetry.lock`) is regenerated so that it matches the new requirement. Third, 1.x has a minimum Python version of 3.10, so the project's declared Python floor and its CI matrix (the set of Python versions that automated tests run on) rise to 3.10 or later. The project owner decides on that last change, so it is best proposed separately.